**Q: I built a skill in Claude Cowork, and it looked fine the one time I ran it. Can I trust it now and stop checking Claude's work?**

Not yet. Working safely in Claude Cowork, where Claude acts on your behalf with your files, folders, and apps, involves two practices. The first is reviewing Claude's plans and its outputs. The second is validating a skill with evals before you rely on it. A skill is something you build for a recurring process, and evals are evaluations that check how it performs. So run evals on your skill before depending on it, and continue to review what Claude plans to do and what it produces.